**Clean headers versus a 10-row preamble in the fraud skill**

A clean header in row 1 needs nothing special in the anthropics/healthcare fraud-detection skill: plain `read_csv(header=true)` loads the `leie`, `article_x_*`, `lcd*` and `ncd_*` reference tables. One file needs more, because ten rows of title and copyright text come before 32 positional columns, of which detectors use about 10. A `select` keeps just those columns, and the ingest options are:

```
opts:{skip:10, all_varchar:true}
```

That file becomes the `pfs` table.